A university's platform team runs its models through AWS, while staff log in to Office with their Microsoft work accounts. Drawing a diagram for new colleagues, a team member gets stuck on one arrow: how does a Microsoft login become access to AWS when someone opens Claude in Word?

The answer is the Bedrock sign-in of Claude for M365, used in third-party platform deployments where the model endpoint is the organization's own Bedrock endpoint. The add-in sends the user's Entra ID token to AWS. AWS exchanges that token for short-lived credentials. Her arrow runs from the add-in to AWS carrying the Entra ID token, which follows the general rule that credentials go to the services the sign-in is for. One exception applies if the team puts a credential in the manifest URL's query string: it also reaches `pivot.claude.ai` on every load, and request logs there record it.